`create_before_destroy` causes a name clash in a forced replacement of a service account (`anthropic_service_account`) managed by the Anthropic Terraform provider. With that setting, Terraform creates the new account first and archives the old one afterward. Two service accounts that aren't archived can't share a name, so the creation step fails. The fix is to set a different `name` for the new account in the apply that replaces the old account.